The owner of a tutoring company tells Claude, "Just look at whatever I opened lately and find the contract." In Anthropic's Small Business plugin, the skills are not meant to discover files that way. The plugin's second tenant-scope rule reads "Search by name, never browse."

Every query to a document store, such as Google Drive, M365, Notion or Dropbox, has to carry one of three things: the business name, the program or project name, or the exact file name the owner gave. "Recent files" and unscoped folder listings are never a discovery path. The rule is one of four built on the principle that a connected document store is not the owner's by default.

To get the contract found, the tutoring owner can give its exact file name, or the name of the program or project it belongs to.